**Automatic simulator shutdown in Claude Code Desktop**

Claude Code Desktop shuts down the simulators it booted for the iOS Simulator pane (public beta, macOS) once they're no longer in use. Three of the triggers are tied to your actions:

* Quitting the app
* Archiving every session that attached the simulator
* Detaching a device from its pane, with the shutdown coming 10 minutes later

An exception covers all three. If Device Hub, where simulator devices are managed on Xcode 27, or Apple's Simulator app is running at that time, Claude Code Desktop leaves its booted devices running.